An employment counsel is asked whether a proposed policy is allowed in each of the six places where her company has staff. The business wants one clear view, and she wants to be able to verify each answer.

The jurisdiction-comparison artifact in Claude for legal teams fits this request. A legal artifact is a ready-made template a team can edit. She names the question and the countries or states that matter. Claude answers it for each one in a single table and marks where the answer is yes, no, or conditional. Every cell links to the law it relies on, so she can open the underlying law for any jurisdiction and check the answer before passing the table on.